**What to save after uploading a file to Anthropic**

Once an app uploads a file to the Claude API's Files API, Anthropic holds the stored copy and the app gets back a value such as `file_011CNha8iCJcU1wXNR6q4V8w`. Every subsequent request about that file depends on this value, since it is what the request sends instead of the file. The right place to keep it is the app's server, where it is available for all later requests. This returned value is called the file ID.